**We switched a workspace to our own S3 bucket for Sealed Safety Data. When is it safe to send real traffic?**

Wait for evidence in the bucket, then wait a little longer. With customer-owned storage in Enterprise Frontier Safeguards (EFS, in beta), the switch doesn't take effect right away.

Send test requests with no sensitive data until new objects show up under `slab/` or `safeguards-data/slab/`. After that, wait 10 more minutes, because Anthropic's servers don't all pick up the change at the same moment. Stick to test requests until that wait ends, since Sealed Safety Data might go to Anthropic-managed storage in the meantime.

This check doesn't work if another workspace already sends data to the bucket. In that case, ask your Anthropic account team first.